**Q: When is paying extra for Claude Opus actually justified?**

Choose Claude Opus when intelligence is your top priority, which means you have complex tasks that require strong reasoning. Making that choice puts quality ahead of speed and cost, because Opus comes with moderate latency and a higher price. It delivers Claude's highest level of intelligence and is designed for sophisticated reasoning and planning. When intelligence isn't the overriding concern, the other two Claude model families fit better: most applications benefit from Claude Sonnet's balance of intelligence, speed and reasonable cost, and Claude Haiku is the pick when speed matters most.